Consistent, cited and explainable responses are what one Claude marketplace listing says a company gets when Claude works from the governed context that its own teams already use. The claim is the vendor's own and appears on the page for Guru. The piece credited with making the link between Claude and that context is the Guru MCP Server.